**Q: Where should a Claude Code plugin install `node_modules` so it persists, and when does that folder get removed?**

Use `${CLAUDE_PLUGIN_DATA}`, which resolves to `~/.claude/plugins/data/<id>/`. The `<id>` part is the plugin identifier with every character other than a letter, digit, `_`, or `-` replaced by `-`. The directory is created on first reference and kept across plugin updates, which suits installed dependencies such as `node_modules`, generated code, and caches.

It doesn't last forever. By default, Claude Code deletes the directory when you uninstall the plugin's only remaining installation. Certain cases keep it, and uninstalling with `--keep-data` is one of them.